A backend engineer at a logistics company spends an afternoon drafting a long onboarding note for Claude Code. It lists every folder, names the test framework and explains how the existing components are put together. Most of that effort is wasted. Claude starts each task in Claude Code by reading the code, and it finds the file layout, conventions, test framework and component patterns by itself.

Her note should cover two other kinds of information. The first is whatever never made it into the repo: the decision her team reached in a meeting, the deploy process that only one colleague remembers, the environment variable that the integration tests need. The second is information that is in the repo but takes a few minutes of digging, because Claude has to repeat that digging at the start of every session. She keeps those items and deletes the folder tour.